Closing a worker's panel as soon as its thread goes `idle` is premature when the thread belongs to a dynamic workflow run in Claude Managed Agents (beta), because that thread may pick up again. Once a thread is archived, its status reads `terminated`. The dependable signal of completion arrives on the primary stream, and it confirms only that the thread is over, leaving open whether a result came back. That signal is `session.thread_status_terminated`.